**Q: Does Anthropic say anything publicly about how many people in Europe use its services? If so, why, and how is it counted?**

Yes. Anthropic publishes information on the average "monthly active recipients" of its online services in the European Union. "Monthly active recipients" is the term to look for, and the measure is an average calculated over a six-month period rather than a count for a single month.

The reason is legal: Anthropic does this in accordance with its obligations under Article 24(2) of the DSA. The information appears on the Claude Help Center page "Designated Point of Contact for Users in the EU", under the heading "European Union Monthly Active Recipients". It covers recipients in the European Union, not Anthropic's users worldwide.